**Q: I'm new to all this, but I'd love to get people in my city together around Claude. Is there an official role for that?**

There is: Claude Community Ambassador. An Ambassador builds and leads the Claude Community in their own city and does so with support from Anthropic. The Claude Community is what Anthropic describes as a place "where problem solvers think together," where people share solutions and help each other. Ambassadors are also the hosts of Claude Community Events, which take place globally and let attendees meet others building with Claude. Anthropic introduces the role, along with its Claude Campus Program, with the line "Build and lead the community you want to see."